Moving Anthropic resources out of the root configuration and into a child module can break initialization. Terraform goes after `hashicorp/anthropic`, which is not the beta Anthropic provider, and `terraform init` ends there. The fix goes in the new module, which needs its own provider declaration. The version constraint stays in the root only.

```hcl
# in the child module
terraform {
  required_providers {
    anthropic = {
      source = "anthropics/anthropic"
    }
  }
}
```

Every module that uses the provider carries this `required_providers` entry.